`bundle_attachment_not_supported` blocks change requests for a Bundle with an attachment that the Claude Tag API (beta, Claude Enterprise organizations only) doesn't support editing. Examples of such attachments are the organization, an environment, a member's account, a project, a member's one-to-one chat with Claude, and an Enterprise Grid as a whole. The status is `400`, even for a request that would leave the Bundle exactly as it is. The API can still delete that Bundle's credentials. Any other change is made in claude.ai.